Having never bought an ad before, Helen, who runs a bakery, is nervous about typing a casual request and finding that her money has already been spent. She also has no idea what steps each platform expects or how small a budget it will accept.

The Adspirer plugin in the Claude marketplace includes a built-in best practices skill, a component that guides campaign creation. It supplies three things: platform-specific workflows, budget minimums and safety confirmations. The workflows and minimums address Helen's uncertainty about steps and amounts. The confirmations address her fear about spending, and Adspirer's listing describes them as "ensuring you always confirm before spending real money." That assurance is the listing's own claim about the plugin. The skill comes built in, so it is part of Adspirer Ads Agent itself.